**The practice profile in the corporate-legal plugin**

The corporate-legal plugin in Anthropic's claude-for-legal repository is organized around one plain-text configuration file, which its cold-start-interview skill writes during setup. The skill's orientation message tells the user that the plugin maintains a practice profile (materiality thresholds, consent style, board format), per-deal folders with diligence grids, closing checklists, disclosure schedules and a compliance calendar. The plugin's skills read the file every time, and anything the user answers can be changed later.

Because every command depends on this configuration, its quality shapes every result. A generic configuration, the skill warns, yields generic output: a default materiality threshold, a default issues-memo format, a default consent style and a default closing-checklist structure. Real materiality cuts, real resolution language and a real house format make the outputs look more as if they came from the user's own desk.

Two rules govern what may enter the file. The first concerns origin. Claude is instructed to build a fresh professional profile from typed answers and explicitly shared documents only. Personal Claude history, unrelated conversations, prior sessions, user memory and the home-directory CLAUDE.md are excluded. When something relevant has come up earlier in the current conversation, such as the company, Claude is to ask before using it.

The second concerns accuracy. If the user states a rule citation, statute number, case name, deadline, threshold, jurisdiction or registration number that Claude can sanity-check, the check comes before the value is written. A conflict is raised for confirmation with the tag `[premise flagged — verify]`. The skill's reasoning is that a wrong fact in CLAUDE.md propagates into every future output.